**An agent that must save tool output early on Claude Sonnet 5.6**

Picture an agent that reads a file through a tool and needs that output many turns later. On Claude Sonnet 5.5, the model is warned before old tool results are cleared from the conversation. On Claude Sonnet 5.6, no such warning comes, so an agent that waits for one can lose the output. Developers should verify that their agent stores needed results in time. The feature doing the clearing is context editing, a beta capability of the Claude API.